**Ask the architect: checking a signup flow against a partner's current docs**

*"Our agent on the Claude API has to click through our web signup flow, then compare what it sees with a partner's integration guide, which was rewritten last month. We are a team of two. How much of this do we have to run ourselves?"*

Possibly none of the tool execution. The job has two halves, and Anthropic provides a tool for each.

Clicking through the flow is work for **computer use**, the tool for GUIs, web apps and other visual interfaces. Claude takes screenshots to see the page and issues mouse and keyboard commands to act on it. Among the Anthropic-provided tools, this is the one that can live on either side. Self-hosted, it is a client-side tool: you run the environment. Anthropic-hosted, it is server-side. A small team that does not want to operate an environment should look at the hosted form, and a team that wants the environment in its own hands should self-host.

Reading the partner's guide is work for **web search / fetch**. It serves two cases: material newer than Claude's training cutoff, such as news, current events or recent docs, and the content of one particular URL. Your guide fits both. Claude sends the URL or a query, Anthropic carries it out, and the results come back with citations, which gives your reviewers something to check the comparison against.

Web search / fetch is a server-side tool. You declare it in `tools`, it executes wholly on Anthropic's infrastructure, and Claude takes care of the remainder. Your one hosting decision, then, is where computer use runs.